# Troubleshooting IAM policies on Claude Platform on AWS

Claude Platform on AWS authorizes each API route through an IAM action prefixed with `aws-external-anthropic`. The entries below cover workspace provisioning and feature lockdown policies.

## A role cannot create or list workspaces

**Check:** whether the `Allow` statement for `CreateWorkspace` or `ListWorkspaces` names a workspace ARN in `Resource`.

**Cause:** both operations are scoped to the account. A workspace ARN has no effect on them.

**Fix:** grant them with `Resource: "*"`. Workspaces can also be created, updated or archived outside the Admin API, either in the AWS Console or, with the Admin role, in the Claude Console.

## Synchronous inference is not permitted after attaching a lockdown policy

**Check:** whether the role holds only this policy, which blocks batch creation and file upload for a workspace handling Zero Data Retention (ZDR) data:

```json
{
  "Version": "2012-10-17",
  "Statement": [
    {
      "Effect": "Deny",
      "Action": [
        "aws-external-anthropic:CreateBatchInference",
        "aws-external-anthropic:CreateFile"
      ],
      "Resource": "arn:aws:aws-external-anthropic:us-west-2:123456789012:workspace/wrkspc_01AbCdEf23GhIj"
    }
  ]
}
```

**Cause:** the statement does not deny `CreateInference`, but it does not grant it either. Deny-only policies carry no permissions.

**Fix:** add an Allow policy beside it, such as `AnthropicInferenceAccess` or a custom single-workspace synchronous inference policy.

## Files are still readable after the lockdown

**Check:** whether the Deny statement names only `CreateBatchInference` and `CreateFile`.

**Cause:** those two actions govern creation alone.

**Fix:** list the other file and batch actions that you want blocked, such as `aws-external-anthropic:GetFile` and `aws-external-anthropic:ListFiles`.